An app built on the Claude Agent SDK for TypeScript can keep its inline `settings` and `sandbox` values off the Claude Code command line and have them delivered after the process starts. Release 0.3.345 introduced this behavior for Claude Code 2.1.327 and later under the name `settingsDelivery`, with the value `'initialize'`. That release also marked an unset `settingsDelivery` as deprecated, since `'initialize'` is to become the default later. Apps tied to an earlier Claude Code have two choices: upgrade Claude Code, or state the other value explicitly.

```ts
settingsDelivery: 'argv' // for Claude Code older than 2.1.327
```